**Does a Bash hook filter look only at the start of the command?**

*My Claude Code hook has `"if": "Bash(git *)"`. If Claude chains something like `npm test && git push`, I assume the hook is skipped because the line starts with `npm`. Right?*

No, it runs. When Claude Code compares a hook's `if` pattern with a Bash command, it first strips leading `VAR=value` assignments, then checks each subcommand, including commands inside `$()` and backticks.

| Pattern | Command | Runs? |
| :- | :- | :- |
| `Bash(git *)` | `npm test && git push` | yes |
| `Bash(git *)` | `FOO=bar git push` | yes |
| `Bash(rm *)` | `echo $(rm -rf /)` | yes |
| `Bash(rm *)` | `echo $(date)` | no |

The filter is best-effort, so enforce allows and denies with the permission system.